Whether you must install the `azure-workload-identity` mutating webhook yourself depends on the cluster. A non-AKS cluster needs it deployed manually. An Azure Kubernetes Service (AKS) cluster receives it automatically once workload identity is enabled, which is the first step in letting pods authenticate to the Claude API through Entra Workload Identity. The same command turns on the cluster's OIDC issuer:

```bash
az aks update --resource-group <RESOURCE_GROUP> --name <CLUSTER_NAME> \
  --enable-oidc-issuer --enable-workload-identity
```